While browsing shared shell aliases, platform lead Oksana finds that some engineers launch Claude on their laptops with `--dangerously-skip-permissions` to avoid prompts. She wants that option closed off company-wide instead of chasing aliases one by one.

That flag starts Claude Code in `bypassPermissions`, the permission mode that runs everything without asking, with a few exceptions. It is meant for isolated containers and VMs only. To block the mode for an organization, an administrator sets `permissions.disableBypassPermissionsMode` to `"disable"` in managed settings:

```json
{
  "permissions": {
    "disableBypassPermissionsMode": "disable"
  }
}
```

Auto mode, where a classifier model reviews actions, has its own key. If Oksana wants to remove that too, she sets `permissions.disableAutoMode` to `"disable"` in managed settings as well.